`analyze_multiome`, from the MultiVI reference of the bio-research plugin's scvi-tools skill, prepares ATAC data by filtering peaks with `min_cells=10` and binarizing accessibility. It trims the peak set only if more than `n_top_peaks` peaks remain (default 50,000), keeping those with the highest accessibility summed across cells. The result is stored in `layers["counts"]`.

```python
sc.pp.filter_genes(adata_atac, min_cells=10)
adata_atac.X = (adata_atac.X > 0).astype(np.float32)

if adata_atac.n_vars > n_top_peaks:
    peak_acc = np.array(adata_atac.X.sum(axis=0)).flatten()
    top_idx = np.argsort(peak_acc)[-n_top_peaks:]
    adata_atac = adata_atac[:, top_idx].copy()

adata_atac.layers["counts"] = adata_atac.X.copy()
```